`claude_project_id` and `tags.claude_project[...]` are the two `group_by[]` values for project reports in the Usage and Cost Analytics API (beta header `analytics-usage-cost-2026-08-24`). The first yields a row for each project. The second yields a row for each value of one project tag:

```
group_by[]=claude_project_id
group_by[]=tags.claude_project[cost_code]
```

In the second form, `cost_code` stands in for the organization's own tag key, while `claude_project` stays exactly as written.